Getting, deleting or querying a Firestore document from Claude Code, or reading from and writing to Firebase Realtime Database, requires a connection between Claude Code and Google Firebase. These database operations are provided by the Firebase plugin, whose marketplace listing names get, delete and query for Firestore documents and read/write for Realtime Database.